After a move by export and import, the old device remains the place to open certain Claude Desktop on third-party (3P) Code sessions, because the move leaves them behind. One kind has a second location too, since an SSH host keeps the conversation of a session that ran on it. The app reports these sessions as **Folders with Code sessions on an SSH host or in WSL that weren’t imported**, where WSL is Windows Subsystem for Linux.